`runner.until_done()`, `runner.runUntilDone()` and `RunToCompletion()` are one-shot variants of the tool runner (beta), and most of Anthropic's SDKs offer one. They are the alternative to iterating over the runner turn by turn. If you do iterate, finding the end is simple: iteration finishes when Claude stops calling tools, and the last message yielded is the final response.

```python
runner.until_done()
```